A news-briefing assistant glues its editorial rules and freshly retrieved articles into one string. Whenever the articles change, the rules are processed anew along with them. The fix in Claude prompt caching on the Messages API is to split `system` into two text blocks, each with its own breakpoint, the `cache_control` marker. The rarely changing instructions come first, and the RAG documents (the retrieved articles) come second. A change invalidates only its own segment and what follows, so new articles leave both the instructions cache and the tools cache valid, where the last tool also has a breakpoint. This is the `system` argument to `client.messages.create` in the Python SDK:

```python
system=[
    {
        "type": "text",
        "text": "...editorial rules",
        "cache_control": {"type": "ephemeral"},
    },
    {
        "type": "text",
        "text": "...retrieved articles",
        "cache_control": {"type": "ephemeral"},
    },
],
```